EFS staffing, for the Enterprise Frontier Safeguards beta on Claude Platform, covers these people:

* **Cloud admin:** runs a setup file from the Claude Console, for Amazon S3 or Google Cloud Storage, that creates the bucket and a key and gives Anthropic access.
* **Organization Admin:** works in the Claude Console to connect the bucket, turn on EFS for each workspace and attach any key.
* **Reviewers:** review Safety Cases after setup.